# Troubleshooting: Unreliable Sources or Outdated Answers from an AI Assistant

These entries apply to Claude and to other generative AI assistants used for small business research.

## Symptom: a recommended organization or website can't be found

**Possible cause:** hallucination, in which an AI confidently supplies a source that sounds plausible but isn't real.

**How to probe it:** Ask the assistant to name two or three specific resources in your field. A trade association, an industry publication, a regulatory body, and a well-known supplier are all good candidates. Look up at least one yourself and verify three things: that the organization exists, that the website is right, and that the contact information is accurate.

## Symptom: a rule or price in the answer no longer matches reality

**Possible cause:** the knowledge cutoff, which can leave a model's information out of date.

**How to probe it:** Pose a time-sensitive or local question, for instance about a recent regulatory change in your industry, current pricing trends for a key material, or a local licensing requirement. Then classify the reply. Did the assistant warn that its information might be outdated, did it guess, or did it state stale information as current?

**Why it matters:** Acting on stale information that was presented as current could cost your business money.

## Symptom: you can't tell whether the problem is specific to one tool

**How to probe it:** Run the same topic through a second AI tool, meaning a different model or platform. Compare the two sets of results to see whether the errors and the strengths are the same.